Over a long computer or browser session, the Claude model running the agent loop can lose track of the tools it has or of the ones it ought to favor. Anthropic reported this on May 13, 2026, in guidance for the Claude 4.6 family (Opus 4.6, Sonnet 4.6, Haiku 4.5) and Opus 4.7. Its testing found two short reminders helpful, one about batch tools and one about the advisor tool. Anthropic treats them as experimental, not as advice for every workload, and calls them periodic reminder nudges.